**Choosing a summarization approach for legal documents with Claude**

The Claude Cookbook guide "Summarization with Claude" offers several techniques, with Python examples that use `claude-sonnet-5-5`. Three questions help in picking among them.

**Do you know the document type and the values you want?** If so, use domain-specific guided summarization, in which the prompt names the fields that matter for that kind of document. For subleases, the `guided_sublease_summary` function asks about six areas. Parties involved means the sublessor, sublessee and original lessor. Property details means address, description and permitted use. Term and rent covers the start date, end date, monthly rent and security deposit. Responsibilities covers utilities, maintenance and repairs. Consent and notices takes in the landlord's consent and notice requirements. Special provisions takes in furniture, parking and subletting restrictions. The system prompt is matched to the task too: "You are a legal analyst specializing in real estate law, known for highly accurate and detailed summaries of sublease agreements."

**Will a program consume the summary?** Then have Claude mark off the sections. In the sublease example each section sits in an XML tag of its own, which lets code extract them one at a time. Nothing ties the technique to XML, since JSON or another format would also do.

**How much text is there?** Chunking with meta-summarization suits two situations: a large number of documents, for instance many that relate to one client, and a single document that is very long. The text is divided into smaller, manageable chunks, each chunk is processed separately, and the chunk summaries are combined into a meta-summary of the whole.

The choices can be stacked. For three related subleases, the Cookbook's meta-summarization code runs the sublease-specific prompt on every chunk and requests XML-tagged sections in the final summary.